**TypeScript: where do I mask parts of a page's text so Claude reads the cleaned version?**

Do it in an `execute` override on your driver for the beta browser toolset. Code after the parent call gets the result and may replace it:

```typescript
class RedactingBrowser extends MyBrowser {
  protected override async execute(
    ctx: BetaToolsetCallContext,
    name: BetaBrowserMemberName,
    input: BetaBrowserMemberInput
  ) {
    const result = await super.execute(ctx, name, input);
    return name === "get_page_text" ? redact(result as string) : result;
  }
}
```

`MyBrowser` is your driver class, and `redact` is a function you write yourself. The name check limits the change to `get_page_text`. Because of the override, the SDK counts all members (browser actions) as implemented, so disable in `configs` any that your driver doesn't serve.